A sales-call coaching tool has Claude's server-side fallback configured, and its developer wants to switch it on only for the turns that matter most, such as the final summary. Coaching sessions are long, so the tool also sends just the newest messages each turn rather than the whole transcript.

That second behavior comes from message threads, a beta feature of the Claude API (header `message-threads-2026-08-12`) that keeps a conversation on the server for a short time. Combining the two has one rule: the `fallbacks` field goes on every request of a thread or on none of them.

The choice is therefore made per thread, not per turn. If the tool wants server-side fallback in a session, it includes `fallbacks` on the request with `"thread": {"type": "create"}` and on each following `"type": "continue"` request. Otherwise it omits the field throughout.